**How Claude Code validates `--mcp-config` entries**

`--mcp-config` entries are each validated when Claude Code starts, and any entry that fails validation is skipped. A `url` entry with no `type` is one example of an entry that fails. Skipping doesn't stop a `claude -p` run, which continues and exits cleanly. To catch an MCP server that never loaded, a script has to inspect `mcp_servers` and `mcp_server_errors` in `system/init`, the session metadata event of the `stream-json` output.